Working on a fashion brand's merchant dashboard, an engineer wants a half-drawn sales card to fetch fresh numbers from the backend while it is still loading. She checks whether the reference design allows that.

It does not. In anthropics/commerce-agents, the functions that fill in a component while its tool arguments are still streaming are partial enrichment hooks. They are synchronous and join from session state only. The merchant ones, in `merchant_agent/enrichment.py`, are `partial_metrics`, `partial_digest`, and `partial_change_preview`. The shopping ones, in `shopping_agent/enrichment.py`, are `partial_products`, `partial_comparison`, `partial_plan`, and `partial_guide`. For her sales card, `partial_metrics` is the hook to read, and any figure it shows must already be in session state from an earlier tool call.